"We both use Claude on Google Cloud, so copy my config," one developer tells another at a soccer match report startup. The copied config picks the model's location with a request field, and the second developer isn't sure it means anything for his deployment.

It depends on which offering he has, because there are two. Claude Models on Google Cloud (Anthropic managed) accepts the `inference_geo` parameter on Claude 4.6 and later models: `"us"` keeps inference in US-based infrastructure, and `"global"` lets it run in any available geography.

On Claude Models on Google Cloud (Google managed), `inference_geo` is not applicable. The endpoint URL or inference profile determines the inference region there, the same way it does on Amazon Bedrock. If his deployment is Google managed, he selects the region through the endpoint URL or inference profile rather than the copied field.